**Why would the Claude API merge my first retained message into the summarized part? I never asked for that.**

It does so in two cases: the first kept message has the same role as the last summarized message, or the first kept message is a mid-conversation `role: "system"` message. A kept message is one that follows the compaction block. Either merge breaks the conditions for kept thinking on preserved-thinking models like `claude-mythos-5-1`. For example, ending the summarized range on an assistant message and starting the kept range on another assistant message triggers it. A reliable way around this is to compact exactly the `messages` of a request you already sent. The kept turns then open with Claude's reply to that request. All of this concerns the compaction beta, enabled by `compact-2026-09-04`.